**When Claude Code needed ripgrep installed separately on Linux**

A separate installation of the search tool ripgrep was the stated requirement for one group of Linux systems that Claude Code began supporting on August 11, 2025. Version 1.0.73 extended Linux support to them with that caveat attached, so installing Claude Code alone did not meet the requirement there. The systems in question were Alpine and musl-based distributions.